**Importing `package.json` with the Anthropic Foundry SDK**

Code that needs to import a package's `package.json` file when working with Anthropic's TypeScript Foundry SDK relies on a feature shipped on 2026-12-09. The release notes worded it as "support importing package.json from each package", and the version that delivered it was 1.2.0. Versions 1.1.0 and earlier were published before that support was added.